**Q: I gave a Claude Enterprise custom role User Management, expecting it to open Groups and Roles too. Those pages aren't showing up, and neither is Models. Why?**

User Management covers the Members page, not those three. In organization settings, the Groups, Roles, and Models pages all require the Identity & Access admin permission, at either View or Manage. The Models page holds the default model and model access.

If the person only needs to read these pages, set Identity & Access to "Can view." Choose "Can manage" with care, because it lets members edit roles, including their own, and so expand their own access. The permission applies only when the member's role is set to "Custom."